A missed webhook delivery does not leave work stranded for good in the claude-quickstarts Cloudflare Containers demo, since the next delivery to arrive picks up whatever was left behind. This works because the Worker responds to each delivery by draining all queued work in the self-hosted environment. The event that prompts this is Anthropic's `session.status_run_started` webhook, which the demo treats purely as a signal to wake up and check the queue.